**`BetaMessageParam.Content` and the content classes of the C# SDK v13 (Claude API)**

`BetaMessageParam.Content` can be `null` in v13 of the C# `Anthropic` SDK (API version `2026-10-21`), because `Content` is optional on `BetaSystemMessageParam`. The content classes changed as well. `MessageParamContent` is now `MessageContentParam`, and `BetaMessageParamContent` is now `BetaMessageContentParam`. System messages use separate classes: `SystemMessageParamContent` holds a string or a list of `TextBlockParam`, while `BetaSystemMessageParamContent` holds a string or a list of `SystemMessageContentBlock`. A `List<ContentBlockParam>` or `List<BetaContentBlockParam>` doesn't convert to system content any more.